**Questions about cards, downloads and @ mentions in Claude Desktop on 3P**

These answers cover three managed-configuration booleans in Claude Desktop on 3P, the third-party deployment of the app.

*Which key lets Claude reply with a chart or a quiz?* `mcpAppWidgetsEnabled`, called "Interactive content" and available since 4.4212.0, lets Claude answer with images or with a chart, quiz, itinerary or other card. Claude finds images where web search uses Brave.

*Will those cards appear in telemetry?* No. Responses recorded with OpenTelemetry lack the cards.

*Does the key control connectors' widgets?* Not on the computer, where those widgets (MCP Apps) show whether it is on or off.

*How can a user open a file that a managed MCP server's tool returns?* `mcpFileDownloadsEnabled` (since 19.28495.0) saves such files for both Claude and the user. It covers `http` entries of `managedMcpServers` and accepts files only from the server's host or a host that sessions may reach through `allowedEgressHosts`. The server picks what Claude reads, so a hostile one can plant hidden instructions in a file.

*Can members point Claude to their own cloud files?* With `mcpFileMentionsEnabled` set to `true` (since 20.12914.0, off otherwise), typing @ in a chat finds files in the member's Google Drive and Box. `managedMcpServers` must have them at Google's or Box's address, though Drive also counts behind the organization's gateway or on a server of that name. Whatever follows the @ is sent to those services before the message itself.